**Q: I've reviewed plenty of AI-drafted memos. In output from claude-for-legal's reg-gap-analysis skill, which cites are most likely to be made up?**

According to this skill in the AI Governance plugin, pinpoint citations carry the highest fabrication risk. These are cites to a precise spot in a text: specific article numbers, annex references, subsection letters, paragraph numbers and standard-clause references. When they come from model knowledge they are tagged `[verify-pinpoint]`, and the skill says they should always be verified against a primary source. It singles out the EU AI Act, noting that its article numbers shifted during consolidation, so every pinpoint cite to the Act should be verified against the Official Journal text.